A wedding-planning agent built on the Claude API compares venues, checks caterers and assembles a budget over dozens of turns. On big weddings it runs out of room before the plan is done, though the couple typed only a few sentences.

Tool use fills the context window from two directions. One is tool definitions, the schemas describing what the agent can call. The other is `tool_result` blocks, the tool outputs that accumulate in the history turn after turn. A long-running agent with many tools, or with many turns, can exhaust its available context before the task is complete.

The developer should check which of the two dominates. On Claude Platform, tool search reduces definitions loaded upfront. Programmatic tool calling keeps intermediate results out of the history, and context editing removes old ones. Prompt caching makes repeated definitions cheaper without freeing any space.